IP allowlisting needs a complete inventory of networks before it is turned on, since this beta feature for Claude Platform and Claude Enterprise organizations blocks covered requests from anything unlisted. To avoid a lockout, list data centers, CI systems, offices, VPNs, proxies, and the workers of any self-hosted sandboxes. Enter their public IPv4 addresses and their public IPv6 addresses. Treat home and mobile addresses with caution, because they can often change without notice.